**Diagnosing self-hosted Claude Code environments**

Ingrid operates her company's own machines for Claude Code on the web sessions. She wants to set the address for her monitoring pages, learn which machine a misbehaving session runs on, and spot outdated runners.

Claude Code 2.1.334 (December 1, 2026) added something for each need:

- The self-hosted runner's orchestrator gained `--health-host 127.0.0.1` for its health and metrics pages.
- In Claude Code on the web, `/status` in your sessions on self-hosted environments gained the environment and machine names and IDs, with a copy button for each ID. Ingrid can ask a developer to run `/status` and send her the machine ID.
- A self-hosted environment's admin details gained a warning when some runners are too old for a model. It names the model and the minimum Claude Code version, which tells her the version to update those runners to.